**Matching a Claude model to the use case**

How quickly a response has to arrive and how good the output has to be are the two requirements to weigh when picking a Claude model, and the right balance depends on the particular use case. Both the expected answer and the generated answer made this point in a test from the Claude Cookbook's RAG (retrieval augmented generation) guide of July 2, 2024. The generated one went further and named a model from the Claude 3 era as an illustration: Claude 3 Haiku.